**Q: When I run `/format plan.md` in the CLI from the Claude Academy MCP course, the whole file gets pasted into the prompt, right?**

That isn't how it works. In the example CLI of Claude Academy's Introduction to Model Context Protocol (MCP) course, selecting a document for the "format" prompt sends the complete prompt to Claude, and that prompt carries two things: the formatting instructions and the document ID, here `plan.md`. Claude then uses the available tools to fetch the document's content and process it. So the prompt tells Claude what to do and which document to do it to, while the content itself is retrieved through tool use.